**Annotated configuration: four secrets, four treatments in Claude Code**

The `sandbox.credentials.envVars` setting of Claude Code decides how each listed environment variable appears to sandboxed commands. This user settings file, `~/.claude/settings.json`, treats four variables differently:

```json
{
  "sandbox": {
    "credentials": {
      "envVars": [
        { "name": "NPM_TOKEN", "mode": "deny" },
        { "name": "GITHUB_TOKEN", "mode": "mask", "injectHosts": ["api.github.com"] },
        {
          "name": "DATABASE_URL",
          "mode": "mask",
          "extract": "://[^:]+:([^@]+)@",
          "onExtractNoMatch": "deny"
        },
        {
          "name": "SERVICE_JWT",
          "mode": "mask",
          "decode": "jwt",
          "maskClaims": ["api_key"]
        }
      ]
    },
    "network": {
      "tlsTerminate": {},
      "allowedDomains": ["api.github.com"]
    }
  }
}
```

*What happens to `NPM_TOKEN` and `GITHUB_TOKEN`?* The first is removed from the starting environment. The second holds a placeholder, and the sandbox proxy substitutes the real token on requests to `api.github.com`, a host that appears in both `injectHosts` and `allowedDomains`.

*How much of `DATABASE_URL` is hidden?* Just the password, which the parenthesized group in `extract` captures. Should the pattern match nothing, `"onExtractNoMatch": "deny"` unsets the variable.

*What does code find in `SERVICE_JWT`?* `"decode": "jwt"` first verifies that the whole value is a JSON Web Token (JWT). Used alone, it would substitute a structurally valid fake token that code can decode. Here `maskClaims` narrows the effect: the token is rebuilt with the top-level payload claim `api_key` masked and every other claim readable. That field needs `decode` and at least one claim name.

*When does the JWT entry leave the value exposed?* In two cases, each with a warning. If the value doesn't verify as a JWT, it passes through unmasked. If the token has no claim matching a name in `maskClaims`, it also passes through unmasked.